**Data handling and beta status of Claude fast mode requests**

Two properties of a fast mode request are easy to confuse: how its data is handled, and whether it depends on a beta header. They follow different rules.

Fast mode is Claude's option for up to 2.5x higher output tokens per second at premium pricing. It uses the same Messages API endpoint as a standard request, with faster inference behind it. The endpoint to which its data handling terms apply is `/v1/messages` with `speed: "fast"`, as in this Python SDK call:

```python
client = anthropic.Anthropic()

response = client.messages.create(
    model="claude-opus-5-5",
    max_tokens=1024,
    speed="fast",
    messages=[{"role": "user", "content": "Hello"}],
)
```

**Zero data retention (ZDR).** Fast mode is eligible, and ZDR applies regardless of the speed setting. One qualification holds: restrictions apply to Covered Models.

**HIPAA.** Fast mode on that endpoint is also eligible for HIPAA readiness.

**Beta headers.** A beta header lets a developer reach experimental features and new model capabilities before they are part of the standard API. The one for fast mode is `fast-mode-2026-02-01`, and the need for it is tied to a specific model and API. It is required in Messages API requests to Claude Opus 5, where fast mode is a research preview. The call above targets Claude Opus 5.5 and sends no beta header, because that model is not listed as needing one. The same is true of Claude Fable 5.2, Claude Mythos 5.2 and Claude Opus 5.6 on the platforms that offer fast mode for them.